**Having Claude Code react to outside events**

A CI run fails or a message lands in Telegram or Discord, and you want Claude Code to respond although you aren't at the terminal. Claude Code can take events pushed by a chat app or by a server you operate, and handle them in the CLI on your own machine. To get this working, you either install a channel plugin or build your own. The feature for this kind of event-driven work is called Channels.